The prompt you type, the documents you share, and the conversation so far are what an AI model attends to in the moment, and they differ in kind from the material it took in while being trained. Claude Academy's AI Capabilities and Limitations course gives each a name: the trained-in material is Knowledge, and the present focus of attention is Working Memory, which the course describes as having the hardest edge among its four properties.